**Claude Tag answered a request that needed my sign-off, and another time it sent me something it could have handled. How do I fix its judgment on this?**

Both mistakes have the same remedy. As the owner, go to the thread where it happened and say so: either that the request should have come to you, or that Claude Tag could have answered it. Then ask Claude to update its memory for the channel. Channel memory is where Claude Tag keeps its instructions for that channel, so include that request along with the correction. Claude applies the correction to later requests in the help channel.